Shift supervisors at a commercial bakery talk through a week of production with a planning assistant, and the chats get long. Its developer wants older turns condensed without Claude losing the reasoning in recent ones, and has a free choice of where to host it.

The fit is compaction with preserved thinking, in beta. The API writes a summary of older messages (compaction), and thinking blocks in the turns kept after it can stay valid. How many models offer this depends on the platform:

- Nine: Claude API, Claude Models on Google Cloud (Google managed), Microsoft Foundry (hosted on Anthropic)
- Seven: Claude Platform on AWS
- Four: Amazon Bedrock
- Four: Microsoft Foundry (hosted on Azure)

The two four-model lists differ: Amazon Bedrock includes Claude Fable 5.1, while Azure-hosted Foundry includes Claude Sonnet 5.6. Requests need the `compact-2026-09-04` beta header.